Simple compaction, done synchronously, is the recommended shape for a Claude API harness that lacks the `compact-2026-09-04` beta (on-demand compaction). On preserved-thinking models such as Claude Fable 5.1, the Tier 3 breaks (tail-kept compaction, background compaction, rolling truncation, a pinned document rewritten every turn) have no append-only client-side form without that beta. A harness that keeps one of them has two choices: send `drop_block` from the swap onward, or strip the thinking from the kept turns. `drop_block` discards mismatched `thinking` blocks instead of failing the request, so that reasoning is lost.